Every request to a board-game rules bot carries the same long rulebook, and the developer parses each free-form reply with fragile regular expressions. The bot is about to move to Claude in Amazon Bedrock, and the developer wonders whether these workarounds must come along.

The `bedrock-mantle` endpoint serves Claude through the Messages API at `/anthropic/v1/messages`, with the request shape used on the Claude API. Prompt caching, worth trying for the repeated rulebook, is supported there, as are structured outputs, the feature to look at instead of regular expressions. Thinking and citations are supported too. Resumable Messages is also offered, but only in beta. A basic Ruby call looks like this:

```ruby
require "anthropic"

client = Anthropic::BedrockMantleClient.new(aws_region: "us-east-1")

message = client.messages.create(
  model: "anthropic.claude-opus-5-5",
  max_tokens: 1024,
  messages: [{role: "user", content: "Hello, Claude"}]
)
```

Amazon Bedrock sets access criteria per model; check Claude Opus 5.5's in the AWS console.